A systems administrator at a consulting company has been told to get Claude usage sorted by client, and he wants to know where to begin. His company runs Claude Desktop on a third-party cloud.

The feature he needs is Cowork usage tags, which are labels that people fill in on their Cowork projects so that admins can break down usage by them. They are in beta for Claude Desktop on third-party clouds.

His first step is a configuration change. An admin defines the tags with this key in the Claude Desktop configuration:

```
usageTags
```

For his purpose he would define a tag for client there. Defining the tags is the starting point: the company's telemetry collector then receives each project's tag values with that project's usage.